**`BetaCacheMissModelChanged`, `BetaCacheMissSystemChanged` and `BetaCacheMissToolsChanged`**

These three objects are possible values of `diagnostics.cache_miss_reason`, the response field in Claude's beta Messages API that explains why the prompt cache could not fully reuse a previous request's prefix. `BetaCacheMissModelChanged` applies when the request's `model` or `speed` differs from the previous request's. `BetaCacheMissSystemChanged` applies when `system` differs. `BetaCacheMissToolsChanged` applies when `tools` differ, for example because tools were added, removed, or reordered.